# Troubleshooting: A Claude API Agent Acts Without Knowing the Result

The entries below cover agents built with the Claude API that lack environment inspection, which is Claude's ability to observe and understand the results of its own actions.

**Symptom: the agent continues through a user interface as though a click had worked.**
A button click can load a different page, open a menu, or trigger any number of other changes. With no view of the outcome, Claude has no means of judging whether the action succeeded or what the interface looks like afterward. Take a screenshot after each UI interaction and let Claude see it.

**Symptom: a file edit breaks functionality that used to work.**
Check whether Claude read the file before changing it. Reading before writing is a pattern that file-handling agents should always follow, because Claude has to understand the current contents of a file before modifying it.

**Symptom: dialogue lands at the wrong moment in a generated video.**
Add a system prompt instruction that directs Claude to use the bash tool to run whisper.cpp and produce caption files with timestamps. Claude can then use those timestamps to verify dialogue placement.

**Symptom: the agent proceeds after an API call that returned the wrong data.**
Have Claude check API responses for the data it expected.

**Symptom: finished content does not match the request.**
Have Claude validate generated content against the requirements.

Most of these fixes come from four practical forms of inspection: reading file contents before modifications, capturing screenshots after UI interactions, checking API responses for expected data, and validating generated content against requirements.